A knitting-pattern designer app has two thirds of a sweater pattern from `claude-opus-5` on screen, the turn is unfinished, and no usable token is left to pick it up.

Resumable Messages, the Claude API beta behind those tokens (header `resumption-2026-10-08`), leaves three routes:

1. **Retry.** Resend an earlier resuming request with its own token and blocks, and discard the responses that came after it. This stops working when that token expires, and server tools can run again.
2. **Start again.** Send the request without a token and without the turn's blocks, and wipe the turn's output from the display.
3. **Ask Claude to continue.** Prepare the turn for a new message first, then add a `user` message after the complete blocks.

These routes aren't for a turn that stopped with `end_turn` or `tool_use`. Those stop reasons have their own steps.